**Q: Allowed values for `interval`, `balanceFactor` and `platform` in a TRES Finance rollup rule?**

A rollup rule aggregates repetitive sub-transactions into one entry per interval, and the tres-rollup-rules skill in the TRES Finance plugin for Claude Code lists these values. `interval` is `DAY` or `MONTH`. `balanceFactor` sets the direction: `INFLOW` means incoming (+1) and `OUTFLOW` means outgoing (-1). `platform` is an uppercase value such as `ETHEREUM`, `BASE`, `SOLANA` or `BITCOIN`, and that list is not exhaustive.

All three are GraphQL enums, so in the query they are written as bare values like `OUTFLOW`, not as quoted strings.